**The gap before a run begins working**

A new workflow run can appear on a Claude Managed Agents (beta) session's stream and then do nothing for some time. A workflow run executes an agent-written program in the background, and its creation and its first work are reported separately. The next event might even be an unexplained pause, `workflow_run.status_idle`, if the run began in the idle state. Show the run as open on creation, and switch it to running when you receive `workflow_run.status_running`.